**Giving a Claude Tag channel tools that aren't pre-installed**

When a Claude Tag channel needs a toolchain missing from the tools pre-installed in cloud sessions, the installation belongs in an environment's setup script. That script executes ahead of Claude's work in the session. The person who arranges this is an organization Owner on a Team or Enterprise plan, and the thing they create is a shared cloud environment, which the channel is then set to use.